**`ZoomMtg.checkSystemRequirements()` in Client View**

`ZoomMtg.checkSystemRequirements()` is the call that checks browser compatibility in an app built on Client View, one of the two views of the Zoom Meeting SDK for Web (the other is Component View). It returns an object whose `browserInfo` property is the value to read. The browser-support reference in the Zoom plugin for Claude (`anthropics/knowledge-work-plugins`) shows it this way:

```javascript
// Client View
const requirements = ZoomMtg.checkSystemRequirements();
console.log('Browser compatible:', requirements.browserInfo);
```